Printing only the text blocks of a Claude message requires narrowing each item of `message.Content` to a concrete type. The Anthropic Go SDK represents a response value with several object variants as a union: one flattened struct with all possible fields from all variants merged together. Two kinds of method convert it. A method of the form `.AsFooVariant()` gives a particular variant, and `.AsAny()`, where present, gives a value for a type switch or a type assertion such as this one:

```go
// message is the result of client.Messages.New()
for _, block := range message.Content {
	if textBlock, ok := block.AsAny().(anthropic.TextBlock); ok {
		fmt.Println(textBlock.Text)
	}
}
```